An on-premise cluster's issuer address never has to answer a request from Anthropic when the keys are registered inline for Workload Identity Federation (WIF) with the Claude API. Anthropic only checks the registered address against the `iss` claim in the token. That address goes in `issuer_url`, next to a label in `name` and the key material in `jwks`:

```json
{
  "name": "onprem-k8s",
  "issuer_url": "https://kubernetes.default.svc.cluster.local",
  "jwks": {
    "type": "inline",
    "keys": [{ "kty": "RSA", "kid": "...", "n": "...", "e": "AQAB" }]
  }
}
```

Together these three fields define the Kubernetes federation issuer.